When a tool's schema accepts any object structure, the prompt is where the exact requirements for the extracted data are stated to Claude. That is why the Claude Academy course "Claude with Amazon Bedrock" advises being very explicit about the desired structure when writing the request. The advice applies to the flexible schema approach, in which a generic tool called `to_json` stands in for a dedicated schema and the prompt names every field that Claude should pass to it.